Automatic caching and cache diagnostics are two parts of prompt caching, which reuses a cached prompt prefix on Claude Platform. Automatic caching takes one top-level `cache_control` field, places the cache breakpoint on the last cacheable block, and moves it forward as the conversation grows. Cache diagnostics explains misses: it compares a request with your previous one and reports where the prompt prefix changed.